Making a score go up is only one reason to iterate on a Claude-powered app against a fixed eval. A team might want cheaper requests, lower latency, or a switch to a different model with the headline metric recovered there. Lifting the headline metric is the recommended aim for a new eval whose score clearly has room to grow. Since each aim changes how the loop runs, agreeing on the hillclimb's goal comes before deciding what to change.